**Help desk reply: "My headcount from the Claude Code Analytics API is wrong"**

Hi Tomasz,

You counted 61 records for Monday and expected 40 developers. Several properties of `/v1/organizations/usage_report/claude_code` explain the gap.

Records outnumber people. Each one holds a single combination of dimension values, so the same actor, which is a user or an API key, can show up several times in one day. Group on `actor` to count, and add an actor's records together for its daily totals.

Some actors have no email. An `actor` whose `type` is `user_actor` has an `email_address`, while one whose `type` is `api_actor` has an `api_key_name`. Your sheet read only the email, so key-based activity landed under a blank name. The `organization_id` field will not separate anyone, since it holds the UUID of the organization.

Account dimensions are among those that split rows. `customer_type` is either `api` or `subscription`. `subscription_type` is `enterprise` or `team`, and it is `null` when no subscription type applies, so keep the null rows.

Coverage has a boundary. Whatever those two fields say, records include only usage authenticated against your Claude Console organization. A colleague who signs in to Claude Code with a Pro, Max, Team or Enterprise plan has that usage attributed to their claude.ai organization, and this API does not return it. The Claude Enterprise Analytics API reports Claude Code activity for Claude Enterprise organizations and takes an Analytics API key instead of an Admin API key.

"Monday" means the UTC day. The required `starting_at` string takes a UTC date such as `2025-09-08`, and the call returns that day and no other. If you match on the returned `date`, expect the RFC 3339 form `2025-09-08T00:00:00Z`.

Regards,
Platform Tooling